**An approval that goes through without its mode update in Cowork cloud sessions**

In a Cowork cloud session, a hook can approve a request and see the approval take effect while the mode update it attached does nothing. That outcome has been expected since October 14, 2026, when Claude Code 2.1.300 was released. Only one part of the hook's allow is skipped, and everything else in it is applied. The skipped part is the `setMode` update from a `PermissionRequest` hook.